Every row in the new "approval" column came back empty. A Ruby developer at a menu-planning service for restaurant chains had built an admin table from one call that lists all customers, and each approval value was `nil`.

The service offers Enterprise Frontier Safeguards (EFS) to its customers through Claude Platform, and a customer's EFS status sits in the `programs.efs` field of that customer's user profile. The field is filled in when the profile is retrieved by ID:

```
GET /v1/user_profiles/{id}
```

Listing user profiles returns the field empty: `null` in JSON, `nil` in Ruby, `None` in Python and Rust, and `Optional.empty()` in Java. The `nil` values therefore say nothing about approval. To fill the column, the developer retrieves each profile individually and reads `programs.efs`, which C# and Go name `Programs.Efs`.